**Code review: the HTTP listener of a Claude Code channel**

Under review is the inbound path of `webhook.ts`, a TypeScript channel server that runs on Bun. A channel is an MCP server that pushes events into a Claude Code session (research preview; Team and Enterprise organizations must explicitly enable channels). The `/events` stream route and the branch bodies are trimmed here.

```ts
const allowed = new Set(['dev'])
const PERMISSION_REPLY_RE = /^\s*(y|yes|n|no)\s+([a-km-z]{5})\s*$/i

Bun.serve({
  port: 8788,
  hostname: '127.0.0.1',
  idleTimeout: 0,
  async fetch(req) {
    const local = /^(localhost|127\.0\.0\.1)(:\d+)?$/i.test(req.headers.get('host') ?? '')
    if (!local || req.headers.has('origin')) return new Response('forbidden', { status: 403 })
    // GET /events route goes here
    if (req.method !== 'POST') return new Response('POST only', { status: 405 })
    const body = await req.text()
    const sender = req.headers.get('X-Sender') ?? ''
    if (!allowed.has(sender)) return new Response('forbidden', { status: 403 })
    const m = PERMISSION_REPLY_RE.exec(body)
    // verdict branch if m matched, chat branch otherwise
  },
})
```

**Listener options.** Keep `idleTimeout: 0`. It stops the server from closing SSE streams that sit idle.

**Host and Origin check.** Binding to `127.0.0.1` does not keep out a web page on the same machine, which can reach port 8788 too. Browsers attach `Origin` to a POST or a cross-site read, and DNS rebinding leaves a `Host` that isn't local. Refusing both cases with 403 is correct.

**Sender gate.** Trusting the `X-Sender` value `dev` suits the local walkthrough only. A real chat bridge checks the platform's user ID, and it POSTs outbound messages to the chat platform in place of the SSE stream.

**Order of checks.** The sender gate comes before the regex, as it should. A body that matches becomes a `notifications/claude/channel/permission` verdict, with `request_id` lowercased and `behavior` set to `'allow'` or `'deny'`. Any other body goes to Claude as `notifications/claude/channel` with `content` and `meta`.